**Q: I'm new to the Zoom Video SDK on Windows. What's the overall path for getting at raw frames?**

The raw video capture example in the partner-built Zoom plugin of anthropics/knowledge-work-plugins boils it down to three steps. First, subscribe to a user's video with `GetVideoPipe()->subscribe(resolution, delegate)`, where the delegate is your object implementing `IZoomVideoSDKRawDataPipeDelegate`. Second, receive each frame in that delegate's `onRawDataFrameReceived()` callback, which hands you a `YUVRawDataI420*`. Third, do something with the pixel data: either write the Y, U and V buffers to a file, or convert them to RGB. Y is the brightness plane, and U and V are the two color planes.

```cpp
IZoomVideoSDKRawDataPipe* pipe = user->GetVideoPipe();
pipe->subscribe(ZoomVideoSDKResolution_720P, capture);
```